An online tutoring startup wants its homework-help backend's Claude API usage to count against the budget and limits of its production environment, without a long-lived key. The backend uses Workload Identity Federation (WIF), which trades an identity provider's JWT for a short-lived Anthropic token under a federation rule.

The rule's `workspace_id` field settles where usage lands. It takes a `wrkspc_...` ID and names the workspace whose quota, billing and rate limits apply to tokens minted under that rule. The workspace must be in the same organization, and the rule's target service account must be a member of it.

Creating a rule requires either `workspace_id` or `applies_to_all_workspaces` set to `true`. The second option enables the rule in every workspace in the organization instead of naming one. For the tutoring backend, the team adds the service account to the production workspace and supplies that workspace's ID on create.